Every time Anthropic ships something new, the IT lead at a publishing house improvises. One launch got a long meeting, the next got a quick yes in a hallway. He wants a routine that he can repeat for his Claude Enterprise deployment.

The routine is three questions, re-run for each new Claude product:

1. Who gets it?
2. What does it carry?
3. Does it move risk?

Most of the existing structure, such as groups, roles and caps, typically carries over, so these questions concentrate on what the new arrival changes.

There is one edge case. A genuinely new kind of product, one that works somewhere the current controls do not look, can add a question of its own. Agent surfaces did this when they added task-scoping to spend guidance. The three questions cover everything else.